One missed session on Monday, four on Wednesday, eleven by Friday: a genealogy service's developer has been writing down how many archive-search sessions the daily review leaves untouched, and wonders whether to worry.

Risk detection on a self-hosted Managed Agents server has two ordinary reasons for skipping work. Sessions are left out if they're too large, and sessions are left out if the check reached a limit. Either can explain a count such as **Last checked 6 of 9 sessions**.

A widening gap between total and reviewed sessions is another matter, because the server might have lost access to the model. The developer should search the server log for `call failed`, `no usable reply`, `session not reviewed`, and `session left out`, which name the sessions. Checks need an inference credential that can call `claude-haiku-5-5`.